**Queued `! git status` in Claude Code while Claude was working. Nothing happened. Why?**

It's waiting for the turn to finish. Shell commands entered with the `!` prefix, along with commands that get queued, are held by Claude Code until Claude's current turn is over. After that they run one by one, in the sequence you queued them. For example, if you queue these two while Claude is busy:

```bash
! git status
! npm test
```

`git status` runs first once the turn ends, and `npm test` follows. Plain messages behave differently: they can reach Claude mid-turn, once running tool calls complete. A few commands, such as `/status` and `/model`, skip the queue and run immediately.